Business email that nobody would ever say is "the most common tell there is" of machine-written copy, in the view of the outreach-composer skill in Anthropic's small-business plugin. The remedy it gives Claude is to voice each sentence as the owner would and to rewrite anything that sounds like a brochure. This read-aloud step comes first among the four fast checks in the skill's reference file, the Slop Test.